Records called `pulse_days`, laid out by the contract file `contracts/pulse-day-record.md`, are kept by one of the two live dashboards in Anthropic's Claude for Manufacturing plugin. No skill other than `morning-plant-pulse` publishes that page. It is the Operations dashboard, and its title is fixed as the site name followed by a set phrase: `<Site>: Operations Command Center`.